Wedding photographers subscribe to a gallery-captioning service, and each studio supplies its own voice guide for Claude. The current design puts all guides in one place and prefixes their names with a studio code.

A prefix doesn't isolate anything on the Claude Skills API. The guides are custom Agent Skills (uploaded folders of instructions, scripts and resources), and any key with access to a workspace can read, use and delete all custom Skills there. The recommended multitenant design is one workspace per tenant, which gives each studio's Skills hard isolation from every other studio.

Two platforms need a check first. On Claude Platform on AWS and on Claude Models on Google Cloud (Anthropic managed), the cloud provider's IAM controls access to workspaces, so those rules should be reviewed before relying on this design. On Google Cloud, for instance, an IAM role covers every workspace in the project.